Blank chat bubbles appeared in a ferry operator's timetable assistant right after a beta flag changed. The display code takes the first item of each reply and shows it to the passenger, and a teammate proposes deleting the unfamiliar items as they arrive.

The assistant uses the MCP connector, the Claude API beta for calling tools on a remote MCP server, now with `mcp-client-2026-09-15`. That flag pins the tool list in multi-turn conversations and is offered on the Claude API and Claude Models on Google Cloud (Anthropic managed). Under it, assistant messages contain `mcp_tool_listing` blocks, and code that reads `content[0]` must skip them.

Deleting them is the wrong fix, since each assistant message has to go back unchanged in later requests, those blocks included. In Python, filter a copy for reading and store the original:

```python
readable = [b for b in response.content if b.type != "mcp_tool_listing"]
messages.append({"role": "assistant", "content": response.content})
```